With AWS credentials, an external key config is deleted by a SigV4-signed curl request to the host for the chosen AWS region. The `--aws-sigv4` and `--user` options handle the signing, `x-amz-security-token` carries the session token, and `anthropic-workspace-id` carries the workspace ID.

```bash
curl https://aws-external-anthropic.$AWS_REGION.api.aws/v1/organizations/external_keys/$EXTERNAL_KEY_ID \
    -X DELETE \
    -H 'anthropic-version: 2026-10-21' \
    --aws-sigv4 "aws:amz:$AWS_REGION:aws-external-anthropic" \
    --user "$AWS_ACCESS_KEY_ID:$AWS_SECRET_ACCESS_KEY" \
    -H "x-amz-security-token: $AWS_SESSION_TOKEN" \
    -H "anthropic-workspace-id: $ANTHROPIC_AWS_WORKSPACE_ID"
```

That is the Claude Platform on AWS form of Delete External Key, which fails for a config that a workspace references.